# From hard-coded patterns to natural-language criteria

In a Claude Code plugin, a command hook holds its validation logic in a script, and a prompt-based hook holds it in a sentence that an LLM interprets. The migration guide in the plugin-dev toolkit's hook-development skill (anthropics/claude-plugins-official) organizes the move between them as a seven-item checklist. The author first identifies the validation logic in the command hook, then converts hard-coded patterns to natural language criteria. Testing follows, using edge cases the old hook missed, along with verification that the LLM understands the intent. The remaining items are to set an appropriate timeout, document the new hook in the README, and remove or archive old script files.

The second item is illustrated by the pattern called "Regex → Intent". A script may detect credential files by their endings:

```bash
if [[ "$file" =~ \.(env|secret|key|token)$ ]]; then
  echo "Credential file" >&2
  exit 2
fi
```

The converted form says what the regular expression was meant to achieve: "Verify not writing to credential files (.env, secrets, keys, tokens)".

Criteria of this kind can share one prompt. In the guide's example of a migrated `hooks.json`, credentials appear as one of four items in a `PreToolUse` entry:

```json
{
  "matcher": "Write|Edit",
  "hooks": [
    {
      "type": "prompt",
      "prompt": "Validate file write safety: system paths, credentials, path traversal, content secrets"
    }
  ]
}
```

The other `PreToolUse` entry in that file has the matcher `"Bash"`, is also of `"type": "prompt"`, and carries the prompt "Validate bash command safety: destructive ops, privilege escalation, network access".